**I run ops at a mid-sized company and keep hearing about a plugin for my kind of work in Claude. What does it cover?**

You're thinking of the Operations plugin for Claude, which is built to help optimize business operations. Its scope spans vendor management, process documentation, change management, capacity planning and compliance tracking. The plugin ships with skills, which you call by a slash name: `/risk-assessment` and other operations skills come with it as a starting point. Another one in the set is `/vendor-review`, for evaluating a vendor. If an admin manages plugins for your organization, the Operations plugin may not be available to you yet.